Lena built a research assistant for her small consulting practice on the OpenAI Agents SDK and now wants to rebuild it on Claude. She began a spreadsheet with each building block of her current framework in one column and blank cells beside them, planning to work out the equivalents by trial and error.

Anthropic provides that mapping. The OpenAI Agents SDK migration recipe takes each OpenAI Agents SDK primitive, meaning each basic building block, and maps it onto the Claude Agent SDK through a single worked example. Lena can follow the example and fill in her spreadsheet from it.

The recipe is different from the migration steps for the Claude Code SDK, the former name of the Claude Agent SDK. Those steps cover package renames and breaking changes for projects already using Anthropic's older TypeScript or Python packages.